Claude for government users who have Claude Desktop open may see a prompt to restart after an owner picks or switches the starting model for their organization-created (self-managed) seat tier. Choosing that model before the tier's users open the app for the first time prevents the prompt. The update arrives at Claude Desktop's next configuration refresh, and the new starting model shows up at the next launch. The settings delivered by that refresh are **Default model**, which triggers the prompt, and **Always start with the default model**.